**The page I get instead of the Claude Console says "Access blocked", shows a note from our IT team, and offers a way to request access. What am I looking at? This is Claude Models on Google Cloud (Anthropic managed).**

That is the page Google shows people it has blocked from the Claude Console, which Google handles as a third-party app. It carries an error code such as `access_not_configured` or `admin_policy_enforced`, and it can include an administrator's message or a way to request access. The block is removed in the Google Admin console, where an administrator holding the **Service Settings** privilege allows the Claude Console app under **Security > Access and data control > API controls**. Expect up to 24 hours for the change to take effect.